A person on a Pro, Max, Ultra, or Team plan who wants to direct a Claude Code session by speaking can do so from a browser, Claude Desktop, or Claude Mobile (iOS and Android). They say what they need, hear Claude respond aloud, and Claude passes the requests to the session. The screen still matters, because that is where plan approvals and permission prompts appear for a response. This beta feature is the Claude Code voice call.